`enabledPlugins` in Claude Code managed settings turns a plugin on for a device, which lets Claude read its files in a local Claude Desktop Code session where `disableSideloadFlags` is `true`. Add the entry in the same managed-settings file, profile, or `HKLM` registry policy that sets `disableSideloadFlags`, written as `plugin-name@marketplace-name` and set to `true`. The marketplace's name is the `name` in its `marketplace.json` file. Claude Code then installs the plugin and keeps it on for everyone who receives those settings. Review the plugin first: its hooks run for those users even where `allowManagedHooksOnly` is `true`.